**Binary responses and model objects as params in Python**

Receiving binary data from a call, and choosing the chunk size in which a binary response is read, both became possible in Anthropic's Python client on 2023-11-08. That date also brought better types for file uploads and the option to supply BaseModels as request params at runtime. All four features were part of anthropic-sdk-python 0.6.0, a release of the Anthropic Python SDK.